**Giving the Go tool runner its opening question**

A tool use conversation with Claude starts from something the user asked, such as the weather in Paris. The Anthropic Go SDK's tool runner is a beta feature reached through `client.Beta.Messages`, and the messages it takes are Beta-namespace types too. The question becomes a block through `anthropic.NewBetaTextBlock`, the block becomes a user message through `anthropic.NewBetaUserMessage`, and the message is placed in a slice of `anthropic.BetaMessageParam`.

```go
messages := []anthropic.BetaMessageParam{
    anthropic.NewBetaUserMessage(anthropic.NewBetaTextBlock("What's the weather in Paris?")),
}
```